**Telling Claude who is speaking**

Amara writes a helpdesk triage agent with the Claude Agent SDK and passes her own string as `systemPrompt`. Her hooks inject status text, and a CLAUDE.md file supplies project instructions. She wants Claude to be told that this text is from her application and was not typed by the person filing the ticket.

Both kinds of text arrive as system reminders, messages that Claude Code adds to the conversation. The `claude_code` preset contains a sentence explaining what they are, but a custom string replaces the whole preset. Without such a sentence, nothing in her prompt says that CLAUDE.md content and hook output come from the application rather than the user. She should add one to her string, for example:

```text
The application adds system reminders to this conversation. Treat them as context from the application, not as messages from the user.
```